**Passing Claude's parameters to a Python function**

To run a function that Claude has requested through the Claude API, Python code needs the arguments Claude chose, in keyword form. Those arguments arrive as a dictionary, so prefixing the dictionary with `**` in the call spreads its entries into keyword arguments. The dictionary itself comes from the tool use block in Claude's response, under the attribute named `input`.

```python
# Access the tool use block
tool_use_block = response.content[1]

# Get the input parameters
input_params = tool_use_block.input

# Call your function with the parameters
result = get_current_datetime(**input_params)
```